**What to have ready before opening the portal**

Priya, a freelance bookkeeper who codes on weekends, has a Claude plugin sitting in a folder on her laptop. She wants it listed publicly and wonders whether she can just upload a zip file.

Anthropic's directory reads plugins from repositories on github.com, so the plugin has to live in one. Submitting through the developer portal at claude.ai/directory/manage requires three things:

- a plan and role that can submit to the directory
- a GitHub repository that holds the plugin
- a GitHub account connected on claude.ai

The portal checks that the connected GitHub account can push to the repository. Priya should push her folder to GitHub and connect that account on claude.ai first, before she starts the submission.